Every request in a Claude Message Batch, an asynchronously processed group of Messages API calls, has its own result. Java code on the ordinary path reads those results as `MessageBatchIndividualResponse` objects. When the same handler is adapted for a batch that needs a beta feature and therefore goes through `client.beta().messages().batches()`, the per-request type takes the SDK's `Beta` prefix and becomes `BetaMessageBatchIndividualResponse`.